**Our admin settings have a Skills over MCP switch. Some of our developers add MCP servers themselves in Claude Code, so does that switch govern those servers as well?**

It doesn't. The switch for Skills over MCP, the beta that lets MCP servers deliver skills, applies only to your organization's connectors. MCP servers that members add directly in Claude Code fall outside it. On Team and Enterprise plans, skills from those directly added servers work only if managed settings turn them on for members who sign in with /login.